**Where do the shell commands run in a Claude Code cloud session? And if we self-host, does Anthropic still sandbox everything for us?**

By default, a Claude Code cloud session runs its shell commands and file edits inside an isolated VM that Anthropic manages.

Self-hosting changes who is responsible. When your organization routes a session to a self-hosted environment, that session runs on your organization's own infrastructure and not in the Anthropic-managed VM. Isolation is then your deployment's job, and so is network egress, meaning the traffic that leaves the session. So the answer to your second question is no: for self-hosted sessions, your deployment has to provide those protections.